Reading through a teammate's branch for a hotel review-response drafter, a developer spots `global.anthropic.claude-opus-5-5` and nearly deletes the first word, taking it for a variable namespace pasted in by accident.

The word is meant to be there. The drafter calls Claude through Amazon Bedrock's `bedrock-runtime` endpoint, which expects an inference profile ID. That ID consists of a prefix, such as `us.` or `global.`, followed by the base model ID:

```text
prefix:                global.
base model ID:         anthropic.claude-opus-5-5
inference profile ID:  global.anthropic.claude-opus-5-5
```

The full string on the last line is what the request should pass. Before changing the prefix or the model, the developer should check which prefixes that model has. They are listed per model under API model IDs in Anthropic's page for Claude on Amazon Bedrock (`bedrock-runtime`).